A journal referee testing a claimed inequality worries that an automated proof run might declare victory in its first or second round on thin evidence. What stops it from quitting early?

In `/math-proof:siege`, the multi-agent skill of the math-proof plugin for Claude Code, the setting MIN_ROUNDS governs this, with a default of 4. The judge is the sub-agent that reads workers' answers and keeps the ledger of claims marked PROVED, REFUTED or OPEN. It may conclude freely from round MIN_ROUNDS on. Earlier than that, it may conclude only with an audited chain in the ledger, and the bookkeeping script, `scripts/ledger.py`, decides whether that condition is met. An early finish thus depends on the script's verdict. The referee can push the free-conclusion point later by putting a token such as `MIN_ROUNDS=6` before the problem.